A team lead, Aiko, changed one value in her project's `settings.json`. Her own sessions keep using the old value, however many times she saves the file. She has forgotten that she set the same option in a second file months ago.

Claude Code reads settings from several files and applies an order of precedence. `settings.local.json` overrides `settings.json`, and both of them override the user-level `~/.claude/settings.json`. When a `settings.json` value seems ignored, a common cause is that `settings.local.json` sets the same key and wins.

Aiko should open `settings.local.json` and look for the key, then change or remove it there so that the intended value applies. The same order explains why a value in `~/.claude/settings.json` loses to either of the other two files. The `/status` command lists the active settings sources for a session.